A new hire at Acme inherits a pull-request labeler and must work out which builds may use the Claude API. The only hint is one line of configuration:

```text
claims.sub.startsWith("repo:acme-corp/") && claims.ref in ["refs/heads/main", "refs/heads/release"]
```

It is the `condition` of a Workload Identity Federation rule, a Common Expression Language (CEL) expression that must evaluate to `true` before a JWT is exchanged for an Anthropic access token. The sole variable available is `claims`, a map of the full decoded JWT claim set, with nested objects as nested maps.

Both halves must hold. A `sub` starting with `repo:acme-corp/` and a `ref` of `refs/heads/main` or `refs/heads/release` passes. A `ref` of `refs/heads/dev` fails, and so does a `sub` starting with `repo:other-org/`.

CEL conditions are security boundaries, so loosening either half grants broader access.